Mei-Ling is writing TypeScript types for a Model Context Protocol (MCP) gateway. She has been pasting the same pair of caching properties into five separate result types and wants one shared definition.

MCP proposal SEP-2549 (created 2026-04-09, Final) defines one: `CacheableResult`, a standalone interface that extends `Result` and owns both caching fields.

```typescript
export interface CacheableResult extends Result {
  ttlMs: number & { readonly minimum: 0 };
  cacheScope: "public" | "private";
}
```

`ttlMs` is the server's hint, in milliseconds and at least 0, of how long a client may cache the response. `cacheScope` states who may cache it. The fields are meant for results of `tools/list`, `prompts/list`, `resources/list`, `resources/read` and `resources/templates/list`. This is the schema as accepted in the proposal, so Mei-Ling should compare it with the current MCP specification, which is authoritative.